# Timeline of an Assisted Form Session with the Zoom Cobrowse SDK

The Form Completion Assistant guide in the partner-built Zoom plugin (Anthropic's knowledge-work-plugins repository) includes a loan application page wired to the Zoom Cobrowse SDK. Below is what the customer's page does at each moment. Throughout, `sessionRef` holds the SDK session object saved at initialization, and `trackEvent` is an analytics function defined by the app.

**The customer asks for help.** A click on the help button sends a POST to the example endpoint `/api/form-assistance-token`. The JSON body carries `role: 1`, the form type `"loan_application"`, the current step and a user ID. The page reads the returned token, starts co-browsing and records `form_help_requested` with the form type and step.

```javascript
const { token } = await response.json();
sessionRef.start({ sdkToken: token });
```

**A PIN arrives.** The session emits `pincode_updated`. Its `payload.pincode` is written into a help widget that reads "Share this PIN with your support agent:", and the widget becomes visible.

**The agent connects.** On `agent_joined`, the customer sees the banner "Support agent is now helping you" and the page tracks `form_assistance_started`.

**The agent departs.** On `agent_left`, the banner changes to "Support agent has left" and `form_assistance_ended` is tracked.

**The customer can stop the session.** The help widget has an "End Assistance" button. Pressing it calls `sessionRef.end()`, provided a session object exists, and hides the widget with the PIN.

**The form is submitted.** The submit handler tracks `form_completed` with a `hadAssistance` flag and the step count before submitting:

```javascript
trackEvent("form_completed", {
  hadAssistance: sessionRef !== null,
  steps: currentStep
});
```